**No separate permission for fetching finished output**

Subtitles for a whole documentary series are translated in one bulk job at a localization studio. The developer's import script already checks on the job, and now she is hunting for a second permission that would let it download the translations.

None is needed on Claude Platform on AWS. One IAM action, `aws-external-anthropic:GetBatchInference`, authorizes both message batch routes:

```text
GET /v1/messages/batches/{id}          batch metadata
GET /v1/messages/batches/{id}/results  batch results
```

A script that can read a batch's metadata can therefore already download its results. If the script's role uses the managed policy `AnthropicReadOnlyAccess`, `AnthropicInferenceAccess` or `AnthropicLimitedAccess`, the action is present through that policy's `Get*` wildcard. It follows that allowing `GetBatchInference` for a mere progress check also hands over the full output, because the two routes share the action.